Screen sharing in the Zoom Video SDK for Web is listed as supported on Chrome 80+, Firefox 75+ and Edge 80+ in the Zoom plugin's web reference, found in anthropics/knowledge-work-plugins. Safari is treated differently: its entry reads 15+ and carries a warning mark in place of a check mark. The reference's Safari notes add that "Screen sharing requires macOS 15+".